**Why checking the stop reason misses a rollover**

A screenwriting assistant written in Python decides that a long session was summarized by testing `stop_reason == "compaction"`. Once in a while a response falls into its refusal handler instead, and recovery goes wrong.

The assistant uses threshold compaction (beta, `compact_20260112` edit) on a Claude API message thread. The API stops at the token trigger even when it writes no summary. The `compaction` block's `content` is then `null`, and `stop_reason` is `"compaction"`, or `"refusal"` if safeguards blocked the summary. The block is the reliable signal:

```python
block = next((b for b in response.content if b.type == "compaction"), None)
if block is not None and block.content is None:
    print("Reached the trigger, no summary")
```

The API stores nothing from the request that reached the trigger, so the usual after-a-refusal handling for threads doesn't apply to this response.